**A reliable sequence for getting the old files back**

Camille freelances on website copy and runs a TypeScript agent from the Claude Agent SDK over clients' pages. Her undo script keeps answering "No file checkpoint found for this message".

File checkpointing restores files to the state at a given user message's UUID, and a fixed order resolves this error. First, set `enableFileCheckpointing: true` (Python: `enable_file_checkpointing=True`) on the original session. Then capture the first user message UUID, let the session complete fully, resume it with an empty prompt, and call `rewindFiles()` once:

```typescript
const opts = {
  enableFileCheckpointing: true,
  extraArgs: { "replay-user-messages": null }
};

// after the original session, run with opts, has fully completed
const rewindQuery = query({
  prompt: "",
  options: { ...opts, resume: sessionId }
});

for await (const msg of rewindQuery) {
  await rewindQuery.rewindFiles(checkpointId);
  break;
}
```

Here `checkpointId` is the first user message's `uuid`, and `sessionId` comes from a message's `session_id`. The `break` keeps the rewind to one call.